Reviewing a finished buyout model, a portfolio company's finance director asks how Claude decided on a particular calculation when his email said little about it.

Anthropic's lbo-model skill, in the model-builder plugin of the financial-services repository, sets a three-step hierarchy for each cell in an LBO (Leveraged Buyout) template that needs a formula.

First, Claude checks the template. It looks for an existing formula (verifying it and moving on if there is one), a comment or note, a row or column label that makes the calculation obvious, or a pattern in neighboring cells. Second, Claude checks the user's instructions for a specified method, stated assumptions or special requirements. Third, and only if neither the template nor the user specifies, Claude applies standard LBO modeling conventions. At that step it documents any assumptions it makes, and it asks the user if it is genuinely uncertain.